**`--aws-sigv4`, `-u` and `x-amz-security-token` together**

`--aws-sigv4 "aws:amz:us-west-2:bedrock"` makes cURL sign a Claude request to Amazon Bedrock's `bedrock-runtime` endpoint. The `-u` option supplies the access key ID and secret access key, and the `x-amz-security-token` header holds the session token.

```bash
curl https://bedrock-runtime.us-west-2.amazonaws.com/model/global.anthropic.claude-opus-5-5/invoke \
  --aws-sigv4 "aws:amz:us-west-2:bedrock" \
  -u "$AWS_ACCESS_KEY_ID:$AWS_SECRET_ACCESS_KEY" \
  -H "x-amz-security-token: $AWS_SESSION_TOKEN" \
  -H "content-type: application/json" \
  -d '{
    "anthropic_version": "bedrock-2023-05-31",
    "max_tokens": 1024,
    "messages": [{"role": "user", "content": "Hello, world"}]
  }'
```

This example calls Claude Opus 5.5. A model ID with a colon in it calls for cURL 8.9.0 or later, which signs such a path correctly.